**Q: Can I treat a successful batch submission as proof that my `max_tokens` values are valid for Claude Sonnet 5.6? I assumed bad values fail up front.**

No, a successful submission doesn't prove that. If some requests in a batch target Claude Sonnet 5.6 with `max_tokens` above 128,000, the Claude API still creates the batch. The failure appears later and per request: each one over the limit ends with an `errored` result.

Validate the value in your own code before submitting, keeping every Claude Sonnet 5.6 request at 128,000 or below, and look at the individual results instead of relying on batch creation. Adding the `output-300k-2026-03-24` beta header won't rescue those requests, since it doesn't raise this model's output limit. Split longer output across multiple requests.